# Annotated log: reading one streamed agent run

The log below comes from an app that streams Claude Opus 5.5 through the Messages API. Each request sends the beta `thinking-display-updates-2026-08-18` and sets `thinking.display` to `"updates"`, so that progress updates, Claude's brief notes for the person watching, contain text.

```text
[1] thinking   (empty)
[2] ... several seconds with nothing to show ...
[3] thinking   "The config sets a 30s timeout. Checking the worker next."
[4] tool_use   read_file
[5] next request sent, with the tool result
[6] thinking   note that the response was cut off
```

**Line 1.** This empty block is reasoning between tool calls, known as interleaved thinking. The `"updates"` value leaves reasoning blocks without text.

**Line 2.** Nothing has failed here. When a response streams, a wait of several seconds ahead of a progress update is expected.

**Line 3.** A thinking block with text is the progress update, and it sits directly before the tool call that it introduces. Lines 1 and 3 show both features in a single response. Another response might hold only interleaved thinking or only progress updates. The difference is purpose: one is reasoning, and the other is a note written for a reader.

**Line 5.** Before this request, the app added the whole previous response to `messages`, thinking blocks included, as it would for any thinking block. The sentence on line 3 is only a summary, and sending its block back hands Claude the full note.

**Line 6.** The second response stopped early. A response that is cut off can close with a progress update that reports the interruption, so an app should not assume that the last update leads into a tool call or a finished answer.